**Four questions about opening and closing a Claude Managed Agents event stream in Python**

*How does Python code receive a session's events?* Claude Managed Agents delivers them over server-sent events (SSE). In the Python SDK, `client.beta.sessions.events.stream(session_id=session.id)` returns a context manager: enter it with `with ... as stream:` and read from it with `for event in stream:`.

*Should the message go out before or after the stream opens?* After. A stream delivers only the events that occur once it is open, so the order is open, send, iterate. The `send` call belongs inside the `with` block, while the connection is live:

```python
with client.beta.sessions.events.stream(session_id=session.id) as stream:
    client.beta.sessions.events.send(
        session_id=session.id,
        events=[{"type": "user.message",
                 "content": [{"type": "text", "text": "Summarize the changelog"}]}],
    )
    for event in stream:
        if event.type == "session.status_idle":
            if event.stop_reason.type != "requires_action":
                break
        elif event.type == "session.status_terminated":
            break
```

*Is every idle event a reason to stop?* No. A `session.status_idle` event whose `stop_reason.type` is `requires_action` says that the session is waiting on the client, and the loop has to keep streaming. Any other stop reason is the cue to break, and so is `session.status_terminated`.

*If the `for` loop runs out of events with no exception, is the turn finished?* Not necessarily. A stream can fail, and it can also end quietly with no error while the turn is still in progress. The only evidence that the turn is over is the status event that ends it. The snippet above covers a single connection; a complete client reconnects until it has read that status.